**Q: When my chat history says one thing and a later email says another, I assume Anthropic's enterprise-search plugin has Claude quietly go with the newest one. Correct?**

No. The knowledge-synthesis skill in that plugin, from Anthropic's knowledge-work-plugins GitHub repository, says: "Always surface conflicts rather than silently picking one version." Its illustrative example lists each conflicting item with a date, then states what the most recent items indicate while noting what came earlier. Here `~~chat` is a placeholder for the connected chat tool:

```
I found conflicting information about the API approach:
- The ~~chat discussion on Jan 10 suggested GraphQL
- But Sarah's email on Jan 15 confirmed REST
- The design doc (updated Jan 15) reflects REST

The most recent sources indicate REST was the final decision,
but the earlier ~~chat discussion explored GraphQL first.
```